**Checking variance commentary from Claude**

The review of Claude's variance commentary happens before the draft is used or shared, in this order:

1. Match the total to the export before reading any explanation. If the two differ, ask Claude which rows it added up.
2. Compare each figure with the row it cites.
3. Compare each explanation with the reason you already know.

When something is wrong, tell Claude in the same chat and ask for a correction. You and your reviewer, such as your controller, sign off on the commentary.